**"This account is not approved by your enterprise admin"**

A sales representative opens Claude Desktop on her work laptop, signs in with the personal account she uses at home, and gets the message "This account is not approved by your enterprise admin". The only thing she can do is log out.

Her company has deployed `forceLoginOrgUUID` in the laptop's managed profile. This key limits standard Claude Desktop sign-in to the company's Claude organization. Anyone who signs in to standard Claude Desktop with an account outside that organization sees this message and can only log out, so she needs an account that is in the organization.

For the administrators who roll the key out, the last step is to restart Claude Desktop after the profile reaches the device. The devices should run version 2.37337.0 or later, because earlier versions ignore the Enterprise Admin Console when the key is set.